**Where to keep a custom SSH wrapper**

For convenience, Isabel put her SSH wrapper script and its key file in a folder that Claude's sessions can also modify. She supports a university's web team and points `GIT_SSH_COMMAND` at that script.

Both files need to move. A Claude Code self-hosted runner (public beta on Team and Enterprise plans) executes model-directed code in its sessions, and the runner's own git runs the named program whenever it clones or fetches. Any program named in `GIT_SSH_COMMAND` or `GIT_ASKPASS` must therefore sit where sessions can't write to it. The rule extends to any key or file that appears on that program's command line.

Isabel should protect these paths the same way as the runner's hooks directory and wrapper script.